Every sign-up for a software vendor's product demo webinar should trigger a personal note with the attendee's link to join. The marketing engineer responsible needs to know when to send it and where the link comes from.

According to the WebSockets event reference in the Zoom plugin, a partner-built Claude plugin in Anthropic's knowledge-work-plugins repository, `webinar.registration_created` is triggered when someone registers for a webinar. Its payload object holds the webinar's `id` and `uuid` plus a `registrant` object with `id`, `email`, `first_name`, `last_name` and `join_url`:

```json
"registrant": {
  "id": "registrant123",
  "email": "attendee@example.com",
  "first_name": "Attendee",
  "last_name": "User",
  "join_url": "https://zoom.us/w/..."
}
```

He addresses the note to `payload.object.registrant.email`, greets the person with `first_name`, includes `join_url`, and uses the webinar `id` to tell which demo they chose.